Claude Duet handles larger jobs from a description of what you need. It works out which apps to use and how much effort the job takes. Bigger results come back as files that you can review and edit, such as a research brief, a financial model, a slide deck, or a dashboard. Finished work appears in the **Make** tab. Claude Duet is a research preview of Claude, available through an invitation on Pro, Max, and Ultra plans in the US, India, Indonesia, Brazil, and Japan.